# How to sequence OAuth app edits around a connector review

With sign-up from your connector, a dialog box in Claude offers **Continue with Claude** to people who add your connector. The feature belongs to Signing in with Claude, a Beta Service whose endpoints, parameters and behavior can change and which might not be suitable for production use. Here, "the app" means the OAuth app that your live server uses.

A connector review request can fail to go ahead in two ways. A change to the app that starts a review cancels a request you already submitted. A data setting on your Claude Console organization, such as a customer-managed encryption key, keeps you from submitting connectors in the Console at all. The steps below deal with the first of these.

1. **List the app changes you still plan to make.** An open connector request does not outlast an app review that a change starts, so any such edit made while the request is open cancels it.
2. **Look at your connectors before you edit.** They appear under **Connectors** on the app's **Settings** tab in the Console. Note which ones have an open request.
3. **Check them again afterward.** If the edit started an app review, the connectors from the canceled request return to **Test link only** or **Not approved**.
4. **Wait until the app's review ends.** That is the point at which to ask again.
5. **Request the connector review a second time.** Use one Claude account that holds the Admin role in the Console organization and a role that manages the listing in the claude.ai organization that owns it.

Opening the connector's test page on claude.ai doesn't start a review, so a test run is no substitute for step 5.